How exposed an asset is to a vulnerability depends on its compensating controls, and reaching that judgment takes several linked steps across separate systems. A scanner raises the finding, the finding identifies a specific software version, and the version leads to the set of assets concerned. An investigating agent must keep hold of this whole chain of evidence, as described in the claude.com case study of Cogent, a startup that builds security agents with Claude.